Two different causes sit behind `compliance_configuration_restricted`, a `403` access error in the Claude Tag API (beta, Claude Enterprise organizations only). Its message is:

```text
this organization's compliance configuration does not let Claude Tag store anything new
```

The first cause is a restricted compliance configuration, such as zero data retention, where the API refuses all `POST` requests, including one that merely clears a value. The second is a customer-managed encryption key, where the API can refuse some requests. For either one, ask your Anthropic account team what your organization can change.